Rahul Sengottuvelu, CTO of Ramp, argued in Anthropic's "Office Hours with Boris Cherny" interview that a company should not be minimizing costs if it knows every dollar spent on tokens makes more than $1. He called that being in "the positive ROI section." He said Ramp expects the cost of the level of intelligence that the Fable model has to decrease over time, as it has for the last few years. Ramp would rather have everybody at the company be familiar with and really good at pushing the frontier on hard problems sooner than later.